Claude can take a freelancer's uploaded invoice file and rebuild it as a cleaner spreadsheet with a financial dashboard. A typical file lists the date, the client name, what the project was and the amount invoiced. From those columns, Claude can produce views fitted to the business, such as total income, income broken down by month, and a list of clients ordered by who has paid the most. The user describes the freelance business and the metrics that matter, and Claude applies spreadsheet features suited to that situation.